**Certificate or TLS handshake failure with the self-hosted Agent Proxy**

A certificate or TLS handshake failure is a reason that a Claude Code runner can report when it can't reach the self-hosted Agent Proxy. Work through these checks:

* The port in use is the proxy's TLS port.
* The listener certificate, `tls.crt`, or a TLS terminator's certificate names the host in the proxy's address.
* That certificate is unexpired.
* The runner trusts both of the proxy's certificate authorities (CAs).